**Q: We're on Bedrock with Claude Desktop. I assumed SSH remote sessions just work with any provider once the admin allows hosts. True?**

Not with every credential. Claude Desktop v1.40609.0 (2026-08-27) added `sshHostAllowlist` (beta) for third-party (3P) deployments, the key that turns on SSH remote sessions in the Code tab by listing permitted hosts. Those sessions worked with a gateway, a Claude API key, or Foundry. With Bedrock and Vertex they worked only when token-based credentials were in use. File-based credential kinds were refused when the session started, and the refusal message named the kind. If your Bedrock SSH session is rejected at start, read that message and check whether your credential is file-based.